**`mcp_tool` as a `tool_name` value in Cowork**

`mcp_tool` is the literal value that Cowork writes to `tool_name` in a `tool_result` OpenTelemetry event when the tool comes from an MCP server, such as a connector. The exception is an MCP tool that replaces a built-in tool such as `Bash` and takes that tool's name. The server and tool names are in the `tool_parameters` JSON string, as `mcp_server_name` and `mcp_tool_name`. When content capture doesn't include `toolDetails`, `tool_parameters` can be absent, and those two names with it. Monitoring is available for Team and Enterprise plans.